A team may discover a hole in the restrictions of its Claude product and find that no prompt repair is possible. The offering shouldn't continue to be handled as non-promptable in that state. It is treated as promptable, with the requirements for promptable offerings applying to it. This outcome comes from the guardrail on fixing gaps in the limit, part of the group that keeps limits working.